**Launch checklist for a live-typing interface on Claude Managed Agents**

Event deltas let an application show a Claude Managed Agents reply while the model is still writing it, instead of waiting for the buffered `agent.message` event that follows each completed model request. Confirm four items before shipping.

1. **Platform.** The feature is offered in beta on the Claude API, Amazon Bedrock, Claude Platform on AWS, and Claude Models on Google Cloud (Anthropic managed), for all models on each.

2. **Beta status.** Whichever model the agent runs on, event deltas are a beta feature. Requests need the beta header `managed-agents-2026-04-01`.

3. **Header on every stream request.** Check that the header reaches the session thread endpoints, such as `GET /v1/sessions/{session_id}/threads/{thread_id}/stream`. These endpoints are gated behind the beta, so a request with no managed-agents beta header at all finds nothing there and gets a 404. A wrong path or a wrong ID produces the same status, so verify all three when a 404 appears. A thread's stream ends in `/threads/{thread_id}/stream`; the form `/threads/{thread_id}/events/stream` does not exist.

4. **Retention.** Managed Agents, event deltas included, does not qualify for zero data retention (ZDR). The one exception is self-hosted Managed Agents under Legacy ZDR. A session is a stateful resource, and its transcript stays stored until you delete it. These terms cover `/v1/agents`, `/v1/sessions`, and `/v1/environments`, so decide who deletes sessions and when.